`claude-fable-5-1-mythos-5-1-system-card`, the last part of the address https://www.anthropic.com/claude-fable-5-1-mythos-5-1-system-card, names both models that this system card treats. The document sets out safety evaluations and deployment decisions for Claude Fable 5.1 and for Claude Mythos 5.1 together. Claude Mythos 5.1 has the same capabilities, specifications and pricing as Claude Fable 5.1, but it is offered only to organizations verified through Anthropic's verification programs, such as the Cyber Verification Program.